**We run Zoom for a whole organization and want to automate app approvals and user requests. What does the admin write scope for marketplace apps give us?**

That scope is `marketplace_app:write:admin`, one of Zoom's classic OAuth scopes, described as "View and Manage marketplace app information for the account". The Zoom plugin's reference in anthropics/knowledge-work-plugins lists eight APIs for it. Three match the non-admin `marketplace_app:write` scope: creating apps, deleting an app, and updating an app by manifest. The other five are:

- Enable or disable user app subscription
- Update app pre approval setting
- Add app allow requests for users
- Update app's request status
- Generate Zoom App Deeplink

For approval automation, the relevant ones are the pre-approval setting, the allow requests and the request status update.